Owen, a paralegal, is preparing a spreadsheet that will receive the legal team's post-closing data. He wants to filter it down to tasks and deadlines, so he asks how the rows are organised and which fields a task carries.

The CSV export of the integration-management skill, in Anthropic's corporate-legal plugin, writes one row per item. A column named `section` indicates which part of the integration tracker the row belongs to: workplan, consents or contracts. The remaining columns vary with that part, so a workplan row and a consent row do not carry the same fields.

The workplan is the phased list of integration tasks, and its columns are:

```
id, phase, description, owner, workstream, priority, deadline, status, blocker
```

Owen can filter a full export on `section`, or request only these rows with `/corporate-legal:integration-management --export --section workplan`.